A logistics company's build system uploads each new release of its internal dispatch plugin for Claude. After Tuesday's release, dispatchers report broken output, and the platform engineer wants everyone back on last week's build without rebuilding it.

The Plugins API, available to Claude Enterprise organizations only, uses one request for moving forward and moving back. The served version is the one members receive. To promote a new build, send its version ID with an Enterprise Admin API key that has the `write:plugins` scope:

```
POST /v1/organizations/plugins/{plugin_id}
{"served_version_id": "<the new version's ID>"}
```

Rolling back is the same call with an earlier version's ID in the body. Because last week's build remains in the plugin's version history, the engineer sends that ID, which carries the `pluginver_` prefix, and it becomes the served version again.